The Sonnet and Haiku families on the Claude API each have a current model and a previous one. Claude Sonnet 5.6 (`claude-sonnet-5-6`) is for tasks that need both speed and intelligence, and Claude Sonnet 5.5 (`claude-sonnet-5-5`) came before it. Claude Haiku 5.5 (`claude-haiku-5-5`) is for fast, cost-effective tasks, and Claude Haiku 4.5 (`claude-haiku-4-5-20251001`) came before it. The 30-day data retention requirement applies to none of the four.